# Design note: who needs repository access when an organization syncs plugins to claude.ai

**Question.** Our plugin marketplace, the repository that lists our own plugins, will be synced in **Organization settings** on claude.ai. Do members need Git permissions, and which credential reads the repository?

**Members.** No member needs access to the repository, and no member's Git credentials are used. Organization sync reads the default branch through the organization's own GitHub or GitLab connection, picking the one that matches where the repository is hosted.

**Credential by host.**

* On github.com, the reader is the Claude GitHub App.
* On a GitHub Enterprise Server host, it is the organization's GitHub Enterprise App.
* On gitlab.com or a self-managed GitLab instance, it is the access token saved in the organization's GitLab configuration for that host. GitLab configurations are in public beta and serve only plugin marketplace sync.

**Consequence for a GitLab layout.** Suppose the marketplace project lists plugins whose sources are other projects on the same GitLab host. The token has to read all of them, so its reach matters more than its type. A personal, group, or project access token is accepted as long as it can read the marketplace project and those plugin source projects. The token is created in GitLab before the configuration is added.

**Registering the GitLab project.** Once the configuration exists, the marketplace is added by its HTTPS URL, for instance `https://gitlab.example.com/platform/claude-plugins`. The entry point is **Add** > **Sync from GitLab** on the **Plugins & skills** page, or **Add plugins** > **Sync from GitLab** where the page is called **Plugins**.